**Q: We're setting up the On-Call Kit and our incident history is pretty thin. We missed the Phase 3 gate by a little. Is there any wiggle room?**

There is none. Anthropic's On-Call Kit sets the Phase 3 setup gate in `eval/replay.md`: at least 70% of replayed diagnoses must be graded ✅ (Correct) or ⚠️ (Partially correct), and zero may be 🚫 (Harmful). A team that misses the bar applies the playbook diffs proposed during the replay, after human review, and re-runs with fresh holdouts, which are resolved incidents the playbooks were not mined from. The file addresses your situation directly: "Never lower the bar; thin history means more mining, not more optimism."